A trademark attorney who handles files for several clients starts work on a demand letter and is asked which file it belongs to. A friend working in-house at a single company never sees that question, and the attorney wonders about the difference.

Both use the cease-desist skill from the ip-legal plugin in Anthropic's anthropics/claude-for-legal repository. The skill tells Claude to check the `## Matter workspaces` setting in the practice profile. Where `Enabled` is `✗`, which is the default for in-house users, Claude skips this step and uses practice-level context. Where workspaces are enabled and no matter is active, Claude asks which matter the work is for. The attorney can answer in either of two ways: switch to a matter, or say `practice-level`.

```
/ip-legal:matter-workspace switch <slug>
```